**Worked example: turning on context editing from Java**

A developer wants to send a request to Claude Opus 5.6 (`Model.CLAUDE_OPUS_5_6`) with the context editing beta enabled, using the Anthropic Java SDK. Beta features are Claude API capabilities offered ahead of general release so that early feedback can be collected and new functionality tested. In Java, most are reached through `beta()` on the client, and each is switched on by attaching its beta header with `.addBeta()` on the message parameters.

```java
import com.anthropic.client.AnthropicClient;
import com.anthropic.client.okhttp.AnthropicOkHttpClient;
import com.anthropic.models.beta.AnthropicBeta;
import com.anthropic.models.beta.messages.BetaMessage;
import com.anthropic.models.beta.messages.MessageCreateParams;
import com.anthropic.models.messages.Model;

void main() {
    AnthropicClient client = AnthropicOkHttpClient.fromEnv();

    BetaMessage message = client.beta().messages().create(
        MessageCreateParams.builder()
            .model(Model.CLAUDE_OPUS_5_6)
            .maxTokens(1024L)
            .addBeta(AnthropicBeta.CONTEXT_MANAGEMENT_2025_06_27)
            .addUserMessage("Hello, Claude")
            .build());
}
```

The bare `void main()` is the JDK 25 compact source form. On an earlier JDK (the SDK supports Java 8 and later), put the body in `public static void main(String[] args)` inside a class.

Check three details when adapting the code. The call path is `client.beta().messages().create(...)`. Both `MessageCreateParams` and the result type `BetaMessage` come from `com.anthropic.models.beta.messages`. The header for context editing is the constant `AnthropicBeta.CONTEXT_MANAGEMENT_2025_06_27`.

Both the model and the header are given as typed constants, the preferred style since it brings auto-complete and deprecation warnings. If the developer later needs a beta header newer than the installed SDK, no constant will exist for it yet. `AnthropicBeta` is an open class, not a closed `enum`, so `AnthropicBeta.of("some-new-beta-2026-01-01")` builds a value from any string, and that value can stand in until an SDK release includes the header.